**Can the Anthropic SDK do the resume loop for me?**

*We have services in several languages and I'd rather not hand-write token handling for Resumable Messages in each.*

The SDKs offer helpers for that. Resumable Messages is the beta feature that continues a paused long response with a resumption token. Supply the helper when you create the client, along with a cap on resuming requests per turn:

| Language | Helper |
|---|---|
| Python | `BetaAutoResumeMiddleware` |
| TypeScript | `betaAutoResumeMiddleware()` |
| C# | `BetaAutoResumeHandler` |
| Go | `betaresumption.WithResumes()` |
| Java | `BetaAutoResumeInterceptor` |
| Rust | `beta_max_resumes()` |

In Python it looks like this:

```python
from anthropic import Anthropic, BetaAutoResumeMiddleware

client = Anthropic(middleware=[BetaAutoResumeMiddleware(max_resumes=3)])
```